**New to this, sorry. A developer showed up as a member of a workspace and no admin remembers adding him. Is there a record of how he got in?**

Yes. The Claude Compliance API logs a `platform_workspace_member_added` activity whenever a member is added to a workspace, and you can fetch it with `GET /v1/compliance/activities`. The record gives `user_id`, the tagged ID of the person who was added, and `workspace_id`. The optional `source` field answers your question: it reads `claude_code_sign_in` when the member was added automatically because they signed in to Claude Code. In every other case the field is absent. The schema also lists an `unspecified` value. If `source` is missing, check the `actor` field to see who performed the addition.